A website visitor who needs qualifying, a lead that has gone dormant and a customer who needs onboarding each match a task that one plugin listing in the Claude Marketplace assigns to AI agents. Its full set covers engaging and qualifying every website visitor, running interactive AI product demos, reactivating dormant leads, following up after events, and handling customer onboarding. The company that claims these five tasks for its agents is Spara.